`allowedMcpConfigFlagServers` is a Claude Code setting in the MCP group. It lets an app, Xcode for example, pass an MCP server to Claude Code while the `disableSideloadFlags` setting is on. The key's scope is `Managed`, which means it goes only in the settings an organization deploys and not in user, project or local settings files.